**Simple edits don't need deep reasoning. How do I make Claude Code think less?**

Lower the effort level. You can do that with the `/effort` command or from inside `/model`, and on simpler tasks it reduces what you spend on extended thinking. The saving comes from the fact that thinking tokens are billed as output tokens.

The other route is to turn thinking off in `/config`. That depends on your setup: check that your model and your provider allow thinking to be disabled before you count on it.